**Once I give up waiting on `scan_unavailable`, the obvious move is always to force a fresh scan, isn't it?**

Only in one case. Suppose every scanned version of the plugin keeps reading `scan_unavailable` in the Plugins API, so results might be unavailable. Stop rechecking at a limit you set yourself, such as 1 hour, and then consider the plugin's scan history:

* **No version has ever had a `pass` or `warn` scan:** Get a new scan now, by uploading the same files as a new version (organization-owned plugin in a `manual` marketplace) or through a retry in claude.ai if one is offered.
* **Some version has had `pass` or `warn`:** Skip the new scan and try again later.